**Google Cloud service account in a Claude Tag bundle: which type, which fields?**

Set `auth.type` to `gcp_service_account_key` when you add the credential through the Claude Tag API (beta, Claude Enterprise plan). Beside the type, inside `auth`, send `key` and `scope`. A third field, `subject`, is optional. The `key` field holds the text of the service account's JSON key file, sent as a JSON string. In a curl body written as a shell heredoc, this line converts the file:

```bash
"key": $(jq -Rs . key.json)
```

Anyone who can work with Claude where the bundle applies can have Claude use the service account, so grant it only the access that Claude needs.